**`results.jsonl` as the basis for latency comparisons**

`results.jsonl` holds the result rows from an eval run in a hill-climb, the loop that changes a Claude-powered app and reruns a fixed eval. With a latency goal, it is where comparisons come from: compute the chosen percentile yourself from its rows and compare configurations at that percentile. The latency column in the hill-climb report is a mean, so it does not give the figure needed.